**Header names without values in a Claude Tag credential response**

After an update to a Claude Tag Bundle credential that sends fixed headers, the example response reveals which header is sent but not what it contains. The header `Authorization` is listed by name, with no value beside it:

```json
"auth": {
  "headers": [
    {
      "name": "Authorization"
    }
  ],
  "type": "bearer"
}
```

This is the `auth` field of a `bearer` credential, as returned by the Claude API's beta Update Bundle Credential endpoint.